**How can I tell whether the Claude Code session I'm in is a normal one or a background one?**

Run `/status` and look at the `Session kind` row, which Claude Code added in v2.1.221. It shows one of three values:

- `background job · attached`: a background session with a terminal attached.
- `background job · unattended`: a background session with no terminal attached.
- `interactive`: any other session.

A background session is a full Claude Code conversation that keeps running without a terminal, and you manage these sessions in agent view, the research-preview screen opened with `claude agents`. If your `/status` output has no such row, check your version, because releases before v2.1.221 didn't report the session kind.